**Case study: reconciling invoices with a Claude Managed Agents agent**

A finance team has a folder of supplier invoices as PDFs, some photographed receipts, and a `ledger.csv` file. It wants an agent on Claude Managed Agents to correct mismatched totals in the ledger. The prebuilt toolset, `agent_toolset_20260401`, covers each step.

- `glob` lists the invoices by fast file pattern matching.
- `read` opens them. It handles PDFs and images from the local filesystem as well as text and Jupyter notebooks, so the invoices, the receipts and the ledger all go through one tool.
- `grep` finds a supplier's ledger lines with a regex.
- `edit` fixes a wrong total by string replacement.
- `write` saves a summary file.

That accounts for five of the eight tools. The others are `bash`, which executes commands in a shell session, and the web pair `web_fetch` and `web_search`.

Everything the agent needs is local, so the team keeps the recommended starting point: `auto` as the toolset's permission policy, and the two web tools off until a job needs one. Because any single tool can be toggled with `enabled`, the team also chooses to disable `bash`, which this task does not use.

```json
{
  "type": "agent_toolset_20260401",
  "default_config": { "enabled": true, "permission_policy": { "type": "auto" } },
  "configs": [
    { "name": "bash", "enabled": false },
    { "name": "web_fetch", "enabled": false },
    { "name": "web_search", "enabled": false }
  ]
}
```

Should the agent later need a supplier's price page, the team can enable `web_fetch` and confine it with `allowed_domains`. The other restriction available for the web tools is `blocked_domains`.